A site reliability engineer has two Claude Code sessions open on one laptop. He asks Claude in the first to pass a huge log dump to the second, named `api-worker`, and nothing arrives. No banner appears in his terminal either.

The explanation sits in the sending session's tool result:

```text
Failed to send to api-worker: Message too large for cross-session delivery: the serialized message is 1,203,844 characters and the limit is 1,048,576.
```

A cross-session message, which Claude sends to another of your sessions on the same machine, is refused when its serialized form exceeds 1,048,576 characters. The receiving session gets nothing at all. Retrying won't help, because the same text fails the same way. The content has to be shortened, split up, or placed in a file the recipient can read.